**Identifying manual-only deployments in Terraform**

Whether a Claude Managed Agents deployment runs on a recurring timetable or only manually can be read from one field. A deployment with a cron schedule has scheduled execution enabled, and the cron variant carries computed timestamps showing when it fires next and when it last ran. A manual-only deployment has null there. The field is `schedule`, found on each item of the Anthropic Terraform provider's `anthropic_beta_deployments` data source.

```hcl
data "anthropic_beta_deployments" "all" {}

output "manual_only" {
  value = [for d in data.anthropic_beta_deployments.all.items : d.name if d.schedule == null]
}
```